**`platformOverrides` and older versions**

`platformOverrides` holds per-operating-system replacements for a `managedMcpServers` entry in Claude Desktop on 3P, but older versions of the app ignore it and use the entry's values. Those versions, and some later ones, also drop a local (`stdio`) entry that has no `command` of its own. Until all devices are updated, put the Windows values in the entry itself. The paths here are examples.

```json
"command": "C:\\Tools\\my-server.exe",
"platformOverrides": {
  "linux": { "command": "/opt/tools/my-server" }
}
```